**Reference Sheet: Two Records a Privacy Team Keeps**

Two working records appear in the compliance-check skill of Anthropic's Legal Productivity Plugin. One tracks individual requests and the other tracks regulatory dates.

**The request log.** A data subject request is an individual's request about their own personal data, and logging it is the last step of intake. Each entry records:
- date received
- request type
- requester identity
- applicable regulation
- response deadline
- assigned handler

**The regulatory calendar.** This record lists known upcoming deadlines, effective dates and compliance milestones. Maintaining it is the fourth of five steps in the skill's monitoring approach. The three steps before it collect information: subscribing to regulators' newsletters, RSS feeds and official announcements; following legal publications that analyze new developments; and reviewing industry association updates for sector-specific guidance. The fifth step is briefing the legal team on material developments that affect the organization's processing activities.

**What the monitoring covers.**

| Area | Examples named in the skill |
|---|---|
| Regulatory guidance | New or updated guidance from supervisory authorities (ICO, CNIL, FTC, state AGs, etc.) |
| Enforcement actions | Fines, orders and settlements that signal regulatory priorities |
| Legislative changes | New privacy laws, amendments, implementing regulations |
| Industry standards | ISO 27001, SOC 2, NIST frameworks, sector-specific requirements |
| Cross-border transfers | Adequacy decisions, SCC updates, data localization requirements |

SCCs are one of the mechanisms for international transfers of personal data. The skill notes that regulatory requirements change frequently and that it does not provide legal advice.